# Briefing: Device Limits and Rendering Load in the Zoom Video SDK for Web

**Subject.** Devices differ in what they can do with the Zoom Video SDK for Web. The Zoom plugin, a partner-built Claude plugin in anthropics/knowledge-work-plugins, gives rendering advice and capability checks for that reason.

**Rendering load.** The plugin's reference says that its best practices show up repeatedly in forum threads on "high CPU", "freezing" and "Safari/Firefox rendering". It advises one rendering pipeline or control in preference to a separate, independent renderer for each participant. Videos should be added incrementally, with CPU and GPU usage measured along the way. For participants who are not the active speaker, a lower-quality subscription is worth considering.

**Checks on the media stream.** Each method below is called on the stream that `client.getMediaStream()` returns after the session is joined.

- `stream.isSupportMultipleVideos()` is false on mobile Safari and lower-end devices, and the app should degrade gracefully in that case.
- `stream.isSupportHDVideo()` tells whether 720p is supported, and HD support should always be checked before HD is enabled. `stream.getVideoMaxQuality()` adds the upper limit as a VideoQuality enum value: 0=90P, 1=180P, 2=360P, 3=720P, 4=1080P.
- `stream.isSupportVirtualBackground()` should always come before a background change, because not every device supports virtual backgrounds.

**Virtual backgrounds.** One method handles all three background operations, depending on its argument: `'blur'` blurs, an image URL sets a custom picture, and `undefined` removes the background.

```javascript
if (stream.isSupportVirtualBackground()) {
  await stream.updateVirtualBackgroundImage('blur');
} else {
  console.log('Virtual backgrounds not supported on this device');
}
```